**Stored wire JSON versus ORM objects**

Wire JSON is the form in which messages were exchanged with the Claude API. A conversation saved through a database or ORM can be replayed either from that stored JSON or from objects rebuilt into messages, and the rebuild can differ from the original. Preserved thinking, on models such as Sonnet 5.5+ and Claude Fable 5.1, requires the earlier conversation to match what each `thinking` block's `signature` recorded, so a lossy rebuild breaks it. Re-rendering the system prompt or opening message on a restart, resume, deploy or new template version is a break too.